Choosing an auth model, scopes and a redirect flow for a Zoom app is the job of `/setup-zoom-oauth` in Claude's Zoom plugin. When the goal is a Zoom meeting flow, whether embedded or managed, the matching command is `/build-zoom-meeting-app`. Bots, recorders and real-time meeting processors are built through `/build-zoom-bot`. All three commands are among the plugin's explicit slash workflows in `partner-built/zoom-plugin`.